**Why bother migrating if both options have a delay?**

*If Access Transparency can lag in a new workspace too, what do I gain by moving our EFS customers off the workspace they already use?*

You avoid a gap that lasts. Access Transparency, the Compliance API record of Anthropic personnel's access to your data, behaves differently in a workspace already carrying traffic: requests sent soon after it turns on can remain uncovered for as long as they're kept. Moving Enterprise Frontier Safeguards (EFS) customers' traffic to a new workspace avoids that. The new workspace can still wait up to 2 hours for recording to start, and access in that time might get no record. Both rules hold on Claude Platform, Claude Platform on AWS, and Claude Models on Google Cloud (Anthropic managed).